The Sonos listing in the Claude marketplace, found at claude.com/marketplace/plugins/sonos-mcp, is a plugin for controlling a Sonos system directly from Claude. Its tagline is "Control your Sonos system," and the page carries an "Add to Claude" link. According to the listing, the plugin covers playing music and radio, grouping rooms, moving music between rooms, seeing what is playing, and setting volume and mute. The description ends with the line "All you need to enjoy Sonos, without leaving the conversation."